**Listing who registered for a Zoom event and who attended a session**

To find out who registered for an event in Zoom Events, send a GET request to the event's `registrants` path; the operation ID is `getRegistrants`. For the attendees of a single session, the request goes to that session's `attendees` path, and the operation ID is `getSessionAttendeeList`. The Zoom plugin for Claude, a partner-built plugin in anthropics/knowledge-work-plugins, files these two read calls under the Registrants tag in `skills/rest-api/references/events.md`.

```
GET https://api.zoom.us/v2/zoom_events/events/{eventId}/registrants
GET https://api.zoom.us/v2/zoom_events/events/{eventId}/sessions/{sessionId}/attendees
```